A Python script that summarizes customer reviews with Claude works on a developer's laptop, then crashes with `ValueError` when the client is created in a fresh container. The code never says which AWS location to use.

Anthropic's Python `AnthropicBedrock` client for Amazon Bedrock resolves the region in order. An explicit `aws_region` argument settles it. Without one, the client reads `AWS_REGION` / `AWS_DEFAULT_REGION`. Next it falls back to the region configured for the boto3 session or AWS profile, including `~/.aws/config`. If nothing yields a region, it raises `ValueError`.

A laptop with a region in its AWS config file passes, while a bare container has none to find. Setting `AWS_REGION` in the container fixes it, and so does passing the argument:

```python
from anthropic import AnthropicBedrock

client = AnthropicBedrock(aws_region="us-west-2")
```